"We've already talked to a dozen bookkeepers, so why show them a rough version?" one cofounder asks the other. Anthropic's Founder's Playbook has an argument for doing so. It holds that real users reacting to something they can actually touch will tell a founder things that a dozen problem-solution discovery interviews couldn't. The two activities ask different questions. The earlier interviews establish that the problem being solved is real. A lightweight prototype, which the guide describes as a functional sample of the idea built with Claude Code, asks potential users to engage with the proposed solution. For these cofounders, the interviews tested the bookkeepers' problem, and the prototype would put their answer to it in the bookkeepers' hands.